**A 429 while only counting tokens**

*So here's a funny one. I wasn't even generating anything, just checking the size of my prompt with Claude's token counter, and I got a 429 back. Can a spending cap show up on that call?*

Yes, a spend limit error can come from that call. The Claude API's `POST /v1/messages/count_tokens` endpoint can return the error code `enforced_spend_limit_reached`, and it does so with HTTP status 429. To see whether that is what you hit, read `error.details.error_code` in the response body and compare it with that string.

Among the endpoint's specific error codes, `enforced_spend_limit_reached` is the only one paired with 429. The endpoint can also return the general HTTP errors, as any method can.